A travel-insurance FAQ bot already has well-tested logic for declined requests and backup models. The team has just switched on resumable turns and finds that the older logic and the newer guidance disagree, for example about which token earns the credit on a retry.

The newer rules win. For a Claude API request that enables Resumable Messages (beta, header `resumption-2026-10-08`), the feature's own refusal rules take priority over the general refusals and fallback rules wherever the two differ. They apply at a `refusal` stop and whenever the request uses server-side fallback.

In practice, the bot reads `stop_details.resumption` to learn whether another model can take over, and uses the resumption token in place of the fallback credit token, for the same credit. It also accounts for the fact that a request resuming a paused turn doesn't fall back.